**Clients are getting 400s from our self-hosted Claude Managed Agents server, yet the log never shows the error message. How do I see it?**

Turn on `logging.errors`. It decides whether the log includes the error messages of `4xx` and `5xx` responses, and it is `false` by default, which is why those messages are missing.

```yaml
logging:
  errors: true
```

The environment variable for the same setting is `CMA_LOGGING__ERRORS`. Know one thing before enabling it: an error message can quote a value that the client sent, so client data can end up in your log. Restart the server after changing the settings file so that the new value applies.